A study tool that never writes the answer for the student: that is how the README of Anthropic's Claude for Legal repository describes one of its learning plugins, using the phrase "Learning mode, not answer mode". Students use it to brief cases, build outlines, prepare for cold calls and the bar, drill with Socratic questions and flashcards, have IRAC work graded, forecast exams and plan their study. The plugin is named `law-student`.